**Routing each ID to the right lookup**

Sort the project IDs in a cost report by their first characters before looking up names. In a Usage and Cost Analytics API report grouped by claude.ai project (beta, Claude Enterprise with access to project tags), an ID from the new projects experience begins with `chan_`, and its name comes from Get Project Usage. One beginning with `claude_proj_` is resolved through Get Chat Project Usage instead. Both endpoints belong to the Claude Enterprise Analytics API.